**Name collision on my S3 bucket. Can I keep the storage destination I already made?**

I'm setting up customer-owned storage for Enterprise Frontier Safeguards with CloudFormation. The deploy failed since the bucket name is taken. I hoped to swap the name and retry with the same entry in the Claude Console.

**Answer:** Start with a fresh entry instead. For EFS (in beta), a taken bucket name calls for three steps:

1. Delete the failed CloudFormation stack.
2. Delete the storage destination, which is your bucket's entry under **Storage destinations** in the Claude Console.
3. Connect a new storage destination with another bucket name.

Then deploy with the command that the **Connect storage** dialog gives you for the new destination, exactly as shown.